Print proofs for a wedding-album service take several minutes to generate. The Ruby app behind it lets Claude request a proof and look up paper prices in the same turn, but the quick price lookup reaches Claude only after the slow proof returns.

Async tools on the Claude Messages API end that delay. The app answers the proof call now with `status: "running"` and sends another `tool_result` for the same call when the proof is ready. Declaring the wait tool is required; Claude calls it when it has nothing else to do or say, and the app does the waiting. The Ruby SDK takes plain hashes:

```ruby
client = Anthropic::Client.new(max_retries: 10)

wait_tool = {type: "wait_20261101", name: "wait", max_wait_seconds: 600}

first_result = {type: "tool_result", tool_use_id: tool_use_id,
                content: "Started the proof. It is still running.",
                status: "running"}
```

The 10 retries help the loop through a short API overload. The hash can't include `is_error` together with `status`.